**`truncated: true` in the MCP Events extension**

`truncated: true` is the one gap signal in the Events extension of the Model Context Protocol (SEP-3415, created 2026-10-05, status Final). It tells the client that the server began delivery at a position later than the cursor the client sent, so events were skipped. A cursor is an opaque, server-managed position in the event stream. The flag does not say why this happened. The cursor may have aged out of the upstream system's retention window, the floor set by `maxAgeMs` (now minus that many milliseconds) may have passed it, or the server may have enforced its own replay ceiling.